**Kill-and-restart: the response to a missed bash deadline**

Kill-and-restart is the recovery step for the Claude API bash tool (`bash_20250124`), a client tool whose commands the application runs in one long-lived shell. Every command gets a deadline. If the deadline passes, the application stops the shell along with everything the command started, then restarts the session. The step is needed because the session finds the end of a command's output by reading a sentinel, a unique line printed after the command. A command that never completes, such as one waiting for input, never lets that line arrive, and the session stays blocked forever.